**A nightly script behaves as if its configuration vanished**

Hana maintains a nightly job that starts Claude Code with the `-p` flag. After a teammate edited the project's configuration, the job began acting as though some of its rules were missing, and she suspected the build machine.

Claude Code reports broken settings in a `-p` run, so the run's messages are what she should read. She looks for wording such as:

- `These settings files have errors`
- `did not load, so nothing in them is in effect`
- `These settings entries were skipped`

The second message says that nothing in the affected files applies to the run, while the third says that particular entries were skipped. Any of the three points Hana to broken Claude Code settings, so she goes back to the teammate's edit.